Spinner verbs are a customizable list of words in Claude Code, one of the small touches that make it feel personal. To change them, ask Claude to customize your spinner verbs; it can add to the default list or replace it. Checking `settings.json` into source control shares the verbs with your team.